**A tool with `AllowedCallers` is listed next to code execution (Go SDK)**

Programmatic tool calling on the Claude API takes two entries in `Tools`. One is your own tool, with `AllowedCallers` filled in. The other is a code execution tool placed in the same slice, and in the Anthropic Go SDK the one to declare is `CodeExecutionTool20260120Param`.

```go
Tools: []anthropic.ToolUnionParam{
    {OfCodeExecutionTool20260120: &anthropic.CodeExecutionTool20260120Param{}},
    {OfTool: &anthropic.ToolParam{
        Name:           "lookup_order",
        InputSchema:    anthropic.ToolInputSchemaParam{Properties: map[string]any{"order_id": map[string]any{"type": "string"}}, Required: []string{"order_id"}},
        AllowedCallers: []string{"code_execution_20260120"},
    }},
},
```